Halfway through a supplier email, a restaurant owner can't think of a polite way to decline a price increase. She wants to ask Claude right then, without leaving the mail app on her Mac. Quick entry in Claude Desktop handles this: it is a text box for Claude that opens over whatever application she is using.

With the chat shortcut enabled, the steps are short. She double-taps the Option key, which is the default shortcut, types her question in the text box that appears, and presses Enter or clicks the arrow icon. The message goes to Claude as a new chat.

This works on every Claude plan, from Free to Enterprise, provided the Mac runs macOS 12 or later and Claude Desktop is running, even if only in the background.